Scope discipline is a rule of the policy-redraft skill in Anthropic's claude-for-legal regulatory-legal plugin, which proposes marked-up policy changes to close a regulatory gap. It tells Claude that if a section of the policy isn't affected by the gap, it should be left alone. The skill gives two reasons: a redraft that touches sections outside the gap looks like the AI opined on things it wasn't asked to opine on, and it makes the review harder.